A developer at a freight-forwarding firm takes the version value from each scan notice and pastes it into a lookup URL. She then compares it with every field of the version records she has stored, and nothing matches.

No match exists. In the `claude_plugin_security_scan_completed` event on the Compliance API Activity Feed, `plugin_version` is not a version ID, and no field of a Plugins API plugin version corresponds to it. The name is misleading because version IDs in feed events are otherwise the same IDs that the API returns.

In her Claude Enterprise organization, the scan state of a particular release is found on the version itself. She can list the history with `GET /v1/organizations/plugins/{plugin_id}/versions` and read each version's `content_scan`, leaving `plugin_version` out of any join.